A less capable model cannot advise a more capable one on the Claude API. Consider a request that runs on `claude-opus-4-8` and names `claude-haiku-5-5` as the model to consult for planning: it fails with `400 invalid_request_error`, because that pair is not valid. Naming `claude-opus-5` instead gives a valid pair. The rule belongs to the advisor tool (beta, type `advisor_20260301`), which requires the advisor, set in the tool's `model` field, to match or exceed the capability of the executor, set in the request's top-level `model`.